**Triage table for the help desk: EFS storage on Google Cloud won't connect**

This table routes reports about customer-owned storage, the Enterprise Frontier Safeguards (EFS, beta) feature that puts Sealed Safety Data in a bucket the customer owns.

Start by confirming the basics. The person connecting the bucket is an Organization Admin, working in the Anthropic organization whose workspaces will use it. They opened the Data retention page of the Claude Console (platform.claude.com/data-controls/retention), selected **Organization** at the top, and looked for **Connect storage**.

| Report | What to do |
| --- | --- |
| **Connect storage** is missing or unavailable | Contact the Anthropic account team |
| **Google Cloud Storage** shows **Not available yet** | Contact the Anthropic account team |
| On Claude Platform, the dialog asks for a provider | Expected; select **Google Cloud Storage** |
| On Claude Models on Google Cloud (Anthropic managed), the dialog asks for a provider or doesn't fill in the number of the project whose organization will use the bucket | Wrong organization; open the Claude Console from that project |
| The project is inside a VPC Service Controls perimeter | Check for an ingress rule that admits Anthropic's accounts, from any source, to `storage.googleapis.com` |
| IP filtering or an IAM deny policy is in place | Make sure neither reaches Anthropic's accounts |
| The Admin API refused an External Storage request | Ask for `error.details.error_code` from the response body |

An External Storage is Anthropic's record of the bucket. For that last row, the Anthropic SDKs put the whole response body in the error's text, so the code can be read there. Rust is the exception: its error text lacks the body, and the developer calls `error_code()` on the API error.